**Q: Our lab uses several AI tools, not just Claude. Are the working habits in AI Fluency for Scientists only useful for Claude? I also don't want to hand my judgment over to software.**

They are not limited to Claude. The "Build good habits for working with AI" part of AI Fluency for Scientists, a beta course on Claude Academy, teaches seven habits that apply to any task and any AI tool. Its premise is that how you work with an AI affects the result as much as what you ask for. On your second worry, the habits are designed to keep you in control: you get better results while the thinking and the decisions remain yours.